**Recovering from a cut-off executor response**

Whether a truncated assistant turn may be kept depends on its content. In a Claude API agent loop built on the beta advisor tool (an executor model doing the work, an advisor model giving guidance), a cut-off turn without any `tool_use` block can stay in `messages`, followed by a fresh user message that continues the response. In either case, discarding the turn and resending with a larger limit works. The limit responsible for this truncation, and the one to raise, is `max_tokens`.